# The shared company profile in Anthropic's claude-for-legal plugins

The plugins in Anthropic's claude-for-legal GitHub repository avoid asking a lawyer the same company questions twice. They use one file, the shared company profile. The litigation-legal plugin's setup skill, `/cold-start-interview`, looks for it at this path:

```
~/.claude/plugins/config/claude-for-legal/company-profile.md
```

Nine kinds of information belong in the file: practice setting, company name, industry, what the company sells, size, jurisdictions, regulators, risk appetite and escalation names. Questions particular to one plugin, such as playbook positions, review framework, house style and supervision model, stay with that plugin.

The skill handles two cases. Where the file exists, it instructs Claude to read it and show a single line confirming the user's name, practice setting, company, industry and jurisdictions. The user may answer "update" to change the shared profile. After confirmation, Claude is to skip the company questions and move to the litigation-specific ones.

Where the file is missing, the skill treats litigation-legal as the first plugin the user has set up. Once the user has chosen quick or full setup and heard the orientation, Claude asks the company questions and saves the answers to the shared profile, following the template at `references/company-profile-template.md` in the plugin root. It then says: "I've saved your company profile — the other legal plugins will read it and skip these questions."

The litigation practice profile, the plugin's own configuration file, has limits on its inputs. The skill tells Claude to draw it only from typed answers and documents uploaded during the interview. Claude is not to read `~/CLAUDE.md`, personal Claude history or other conversations, and must ask before using anything relevant that already appears in the current conversation.